**Q: I believe the commerce-builder flow command records what it did in my project notes when it finishes. Is that so, and what comes next?**

That is right. The `/add-commerce-flow` command of the commerce-builder Claude Code plugin (repository anthropics/commerce-agents) ends by telling Claude to update the decision record with the flow indexed and the methods wired. The record is the `## Commerce agent decision record` section of the project's `CLAUDE.md`, which holds details such as the agent's role and which backend methods are stubs. Claude is also told to suggest `/author-commerce-evals`, the plugin command that builds the eval suite.